**A failed install didn't stop the run**

Mei's CI pipeline launches `claude -p --init` with a prompt. Her install script runs as a Claude Code `Setup` hook, a handler triggered by that flag. When a download fails, the script exits with an error and prints JSON that sets `continue` and a `systemMessage`. Claude Code carried on regardless, and the message never appeared.

`Setup` hooks have no power to block. Execution continues whatever exit code the hook returns. On every exit code, success included, Claude Code also discards the hook's JSON output fields, such as `systemMessage`, `continue`, and `hookSpecificOutput.additionalContext`.

Mei therefore can't use `Setup` as a gate or as a way to tell Claude something. For the gate, she moved the check into a pipeline step ahead of the `claude` command. For context, a `SessionStart` hook can return `additionalContext`.